**We're porting an agent from the TypeScript Claude Agent SDK to the Python one. I figured hook events were identical in both languages. Anything to watch for?**

The event lists differ. The TypeScript Claude Agent SDK supports additional hook events beyond those in the Python SDK, including `SessionStart`, `SessionEnd`, `TeammateIdle`, and `TaskCompleted`. Those four are examples and may not be the whole difference, so check every event your TypeScript code registers before you port it. The Agent SDK hooks guide has the full event compatibility table.

Some events are shared. `PreToolUse`, which lets a callback check a tool call before it runs, can be used through the `hooks` option in both Python and TypeScript.